How well a predictor's refolded complex agrees with the original design model is recorded as DockQ, either for each predictor's refold or as their mean, in a column called `pose_agreement`. Beside it, every structure predictor gets its own `<predictor>_interface_confidence` column. The same row identifies the design through `id, sequence, length, generator, site` and ends with `cluster` and `notes`. Each designed miniprotein binder has one such row, and the file holding them is `designs.csv`, an output described in the Binder Gauntlet guide in anthropics/life-sciences.